Idle connections don't always stay open, because some networks might cut them after a period of time. That matters for non-streaming calls in the Anthropic TypeScript SDK, where the API sends headers only once the response is complete. A dropped connection can leave the request failed or timed out with nothing received from Anthropic. To limit this risk, avoid setting `max_tokens` to a large number unless the request uses streaming.